# How to Hand Charts from Task 4 to Task 5 in the initiating-coverage Skill

The initiating-coverage skill, part of the equity-research plugin in Anthropic's anthropics/financial-services repository, builds a first-time equity research report in five tasks. Task 4 (Chart Generation) produces the images, and Task 5 (Report Assembly) places them in the final Word document. These steps cover the handoff.

**1. Count the files.** The skill requires at least 25 chart files before Task 5.

**2. Find the four mandatory charts.**
- chart_03: revenue by product, a stacked area chart
- chart_04: revenue by geography, a stacked bar chart
- chart_28: sensitivity of the discounted cash flow (DCF) valuation, a heatmap
- chart_32: the valuation football field, which shows valuation ranges as horizontal bars

**3. Check quality and names.** Every chart must open and display correctly, be saved at 300 DPI for print quality, and follow the convention `chart_##_description.png`.

**4. Package them.** All charts go into one zip file, together with a chart index that lists each file with its category.

**5. Gather the other inputs.** The zip of 25-35 PNG/JPG charts is one of four things Task 5 needs. The others are the Task 1 company research document (6-8K words), the Task 2 Excel financial model with all 6 tabs, and the Task 3 valuation analysis with its price target and recommendation.

The number of charts matters because of how the report is laid out. The skill holds that good equity research is text-dense with many illustrating images, and it gives 60-80% page coverage and 1+ chart per page as the standard. Task 5 therefore intersperses a chart every 200-300 words.